**Q: With the Zoom Meeting SDK for Windows, I assume I should start grabbing raw data as soon as I see `MEETING_STATUS_CONNECTING`. Correct?**

No. In the example from the Zoom plugin's zoom-meeting-sdk-windows skill, `MEETING_STATUS_CONNECTING` only signals that the app is joining. The place to start raw data capture is `MEETING_STATUS_INMEETING`, and `MEETING_STATUS_ENDED` means the meeting is over. These statuses reach a listener class derived from `IMeetingServiceEvent` through `onMeetingStatusChanged`:

```cpp
void onMeetingStatusChanged(MeetingStatus status, int iResult) override {
    if (status == MEETING_STATUS_CONNECTING) {
        if (onMeetingJoined) onMeetingJoined();
    }
    else if (status == MEETING_STATUS_INMEETING) {
        if (onInMeetingCallback) onInMeetingCallback();
    }
    else if (status == MEETING_STATUS_ENDED) {
        if (onMeetingEnded) onMeetingEnded();
    }
}
```

The name `onMeetingJoined` can mislead: that callback fires on the connecting status, and the example's function behind it prints "Joining meeting...". The function tied to the in-meeting status prints "In meeting now!" and carries the comment "Start raw data capture here".